Shoppers comparing washing machines use an assistant whose background jobs sometimes wait in a queue for many minutes. One job tries to resume an unfinished turn and gets a 404.

The assistant uses Claude API message threads (beta), which are short-lived: expect expiry 5 minutes after the last stored response, possibly sooner. A response that stopped with `stop_reason: "pause_turn"` is normally resumed by a continue request with `"messages": []`. When that request returns a 404 error, resend the entire conversation in a new create request, with the paused response included:

```python
replayed = client.beta.messages.create(
    model="claude-opus-5-6",
    max_tokens=1024,
    system=system_prompt,
    tools=tools,
    messages=history_with_paused_response,
    thread={"type": "create"},
    betas=["message-threads-2026-08-12"],
)
```

Further turns continue from `replayed.id`. This recovery depends on the app having saved every message itself. Other steps apply if the request enables Resumable Messages (beta).